**Query params for `GET /v1/vaults`?**

*What can I put in the query string when listing vaults on the Claude API? Is anything mandatory?*

Nothing is mandatory. The beta List Vaults endpoint takes three query parameters, all optional:

- `include_archived` is a boolean that decides whether archived vaults appear in the results. It defaults to `false`.
- `limit` is a number capping how many vaults come back per page. It defaults to 20 and tops out at 100.
- `page` is a string holding the `next_page` value from an earlier List Vaults response. Omit it to get the first page.

A bare `GET /v1/vaults` therefore returns the first page of up to 20 vaults, with archived ones left out.